**Claude Approvals and GitHub IP allow lists**

Claude Approvals sends requests to GitHub in order to report who still has to approve a pull request. GitHub refuses those requests when they come from an address that isn't on an organization's IP allow list, and this can leave no check or comment. Ask an owner of the repository's GitHub organization or enterprise whether it restricts access by IP address. If it does, ask that owner to allow all of Anthropic's outbound addresses, then push a commit to your pull request.